**When the dd-checklist skill is used**

Anthropic's dd-checklist skill, from the private-equity plugin in the anthropics/financial-services repository, is intended for three situations: kicking off diligence, organizing a data room review and tracking outstanding items. Its description lists five trigger phrases: "dd checklist", "due diligence tracker", "diligence request list", "what do we still need" and "data room review".